Which numbers can be trusted, and what needs fixing: those are the two things a person in a plant needs to learn from a report about a data problem. The mechanism that caused the problem is not something they need. This view of the reader appears under the heading "Saying it well" in `absent-is-not-zero.md`, the shared guidance for skills in Anthropic's Claude for Manufacturing plugin.